Ingrid builds a tide-and-weather briefing for sea kayakers and subscribes to Claude Ultra. She has been waiting for an email with a coupon code to fund her API calls.

The monthly Claude API credits on a Max or Ultra plan are claimed by linking a Claude Console organization, and the subscriber is the one who does it:

1. Confirm that you hold the Admin or Billing role in the Console organization that should receive the credits.
2. On claude.ai, go to **Settings > Billing**.
3. In the **API credits** section, select that organization. Linking accepts the program terms.

The credits then appear under **Promotional credits** on the Console's Billing page, and Ingrid makes her first request in the linked organization. She should choose with care, since changing the linked organization later means contacting support.